Tool schemas from a Model Context Protocol (MCP) server go straight into Claude's context window. That is why the way a server splits its operations into tools carries more weight than most developers assume. This reasoning comes from Anthropic's `build-mcp-server` skill in the mcp-server-dev plugin, which makes choosing a tool-design pattern a phase of its own, Phase 3, ahead of picking a framework and scaffolding.